**Q: TypeScript calls it `identityTokenProvider`, so I typed that into our PHP service and expected it to work. Wrong name?**

Yes, PHP uses the shorter `identityProvider`. The option that supplies an identity token for Workload Identity Federation (a Microsoft Entra token, for Azure workloads calling the Claude API) has its own name in each Anthropic SDK:

- Python: `identity_token_provider`
- TypeScript: `identityTokenProvider`
- PHP: `identityProvider`
- C#: `IdentityTokenProvider`
- Go: `option.WithFederationTokenProvider()`
- Java: `IdentityTokenConfig`
- Rust: `.identity_token()`

Once you supply it, the SDK handles the token exchange and the refresh loop. Where the option takes a token provider, the SDK calls it again for every refresh.